A pharmacist asks for every drug mentioned in a discharge note, each recorded separately. The trouble is that he cannot know in advance how many there will be or what they are called.

The clinical-note-extract skill, from Anthropic's anthropics/healthcare GitHub repository, has a firm rule for its extraction schema, the object that lists the variables to pull from a note: one field holds one value. A single field is therefore not the place for a structured set of drugs. For "all medications" or a similar request, the skill prescribes two passes. The first extracts the list as free text. The second re-runs the extraction with a per-item schema built from that list. The pharmacist's first run reveals which medications the note names, and the second run gives the items their own fields, each with a single value.